# Troubleshooting: No Stable Version of Managed Agents Webhooks Turns Up

**Symptom.** A developer wants Claude Managed Agents to report when a session, a long-running interaction with an agent, pauses for input or terminates. Webhooks fit that need: they are notifications of major state changes, delivered to an HTTPS endpoint so that the application doesn't have to poll. The developer sees the feature marked as beta and starts searching for a model or platform where the label is absent.

**First guess: pick another model.** Changing the model leaves the status as it is. Webhook support comes through the Managed Agents API, where it spans all models, and each one carries beta status. An agent on `claude-opus-5-6` and an agent on `claude-haiku-5-5` are in the same position.

**Second guess: pick another platform.** Two platforms offer Managed Agents webhooks, the Claude API and Claude Platform on AWS. Both have the feature in beta, so a move from one to the other gains nothing here.

**Third guess: look for a webhook-specific header.** No such header is listed. The list of required beta headers for webhooks has a single entry:

```
managed-agents-2026-04-01
```

**Cause.** The label describes the stage the feature is at, and it isn't a sign of misconfiguration. Experimental features and new model capabilities become available through beta headers before they are made part of the standard Claude API, and Managed Agents webhooks are reached in that way.

**Resolution.** Choose the model and the platform on the project's other requirements, use the `managed-agents-2026-04-01` beta header, and register the endpoint on the Webhooks page of the Claude Console. Subscribe to event types such as `session.status_idled` and `session.status_terminated` before they are needed, because an event emitted while no endpoint is subscribed to its type is never delivered.